`sshHostAllowlist` set to an empty array turns off SSH sessions in Claude Desktop, the sessions that run Claude Code on a remote machine:

```json
{
  "sshHostAllowlist": []
}
```

The empty array has to be set in every managed source. An organization that delivers server-managed settings, for example, sets it there and in Claude Code's managed settings on each computer. This step is for users who sign in to Desktop with a Claude account.